# Retrospective: fast mode switched on to cut spend

**Background.** A team running a chat-based study assistant on Claude Platform wanted a smaller bill. An engineer enabled fast mode, assuming quicker output would be cheaper. Spend went up, and responses showed `usage.speed` as `"fast"`, which means the request is priced at fast mode rates.

**Cause.** Fast mode sells speed. Its token prices are double the standard ones, and in return output arrives at up to 2.5x more tokens per second with quality unchanged. Because it saves nothing, it is the final entry in the order of cost levers.

**What was skipped.** Prompt caching, which reuses repeated context across requests, belongs first. It costs no quality and speeds up responses. In Anthropic's tests it reduced a small triage agent's cost by 83% to 86% and a research agent's cost by a factor of 4.8 to 7.2. Input trimming, which is neutral for latency, removed another 21% to 26% from the triage agent's bill.

**Cache duration.** Students stop to think between messages, so the team must count those gaps. When 1 turn in 10 followed a pause, the 5-minute default cost 54% more than the 1-hour duration. At 1 in 20 the two cost about the same. The longer duration has no quality cost, and on earlier models it stayed warm after a pause.

**A proposal deferred.** Someone suggested adding a second model. The multimodel strategies, advisor and then orchestrator, wait until caching, trimming, tool search, code execution for data files, the Batch API, a prompt audit, a model upgrade, effort changes and output-length settings have been tried. Only fast mode ranks behind them.

**Actions.** Turn fast mode off unless speed is worth the doubled price, enable caching, measure pauses, then trim.